After the agency changed where usage data is sent, a software tester opened Claude Code, met an unfamiliar question about settings, chose **No**, and the program closed. Her nightly scripted job, meanwhile, ran without any question.

Both outcomes are expected for Claude Code connected to Claude for Government (early access). An organization's settings can include items that Claude Code asks users to approve, such as a Telemetry endpoint. When they do, Claude Code shows a **Managed settings require approval** prompt the first time and again whenever those settings change. Choosing **No** exits Claude Code, so to keep working she starts it again and approves the settings.

Unattended runs behave differently. A command such as `claude -p` applies the settings without prompting, which is why her script didn't stop. Administrators who change such an item can tell interactive users to expect the prompt.